Lead times can double around a vendor shutdown, and an announced vendor price increase sometimes makes buying early worthwhile. A planned sale or promotion also affects an order, as does a big job, contract or event that will draw stock down. Claude is directed to ask the owner about each of these known events and record them as one-time adjustments to specific items, marked every time as owner-supplied and not computed. The direction comes from Anthropic's Small Business plugin, in the seasonality reference of its inventory-planner skill.